What exactly do you want to do, how do you currently plan to do it, why will it be a big deal if it works, and what do you think the major risks are? A scientist proposing a new project is invited to cover these four points, however briefly, and can state uncertainty. The request comes after Claude has summarized the idea, placed it in its general research area and drawn out its kernel. These are the instructions for the "Pitch an Idea" option of scientific-problem-selection, a skill in the bio-research plugin of Anthropic's anthropics/knowledge-work-plugins repository.